**Signing in to git when a credential helper already exists**

Git can have a credential helper in place and still need you to sign in while Claude Code runs a `/ship` or `/steward` watch, the follow-up work that Claude does on a pull request. Trigger the sign-in yourself from another terminal in the checkout by running `git push --dry-run --no-verify origin HEAD`, then enter your credentials at git's prompt. The message that calls for this fix is `Cannot prompt because user interactivity has been disabled`.